**Q: Okay, my first Claude Managed Agents agent runs, which is exciting! What's beyond one agent with a prompt? I don't know the feature names to search for.**

Three names are worth searching for.

**Outcomes.** Claude Managed Agents lets you write outcome definitions, which come with evaluation hooks and success criteria configuration. Start here if you want to spell out what success means for a task.

**Multi-agent orchestration.** This covers composition patterns, sub-agent invocation and result handoff. It fits work that you want to divide among several agents.

**Skills.** Managed agents have a packaging and loading model for skills, which governs how a skill is bundled and how it gets loaded.

Pick by need: judging results, dividing work or packaging a capability.